In Anthropic's `commercial-legal` plugin, part of the anthropics/claude-for-legal repository, the `review-proposals` skill instructs Claude to present the playbook-monitor agent's playbook update proposals one at a time. For each proposal, Claude is to display the full proposal block and then offer the attorney four options: Accept, Reject, Edit and Defer.